**I'm new to Managed Agents and tried listing lots of event types in `event_deltas[]` to stream everything incrementally. I got a 400 mentioning `event_deltas`. What's allowed?**

Just two values: `agent.message` and `agent.thinking`. The `event_deltas[]` query parameter opts a Claude Managed Agents stream connection in to live previews and is repeated once per event type. Any other value returns a 400, and so does a request with more than 100 values. A valid Python SDK call looks like this:

```python
stream = client.beta.sessions.events.stream(
    session_id=session.id,
    event_deltas=["agent.message", "agent.thinking"],
)
```

Expect different output from each: `agent.message` produces an `event_start` followed by text deltas, while `agent.thinking` produces only the `event_start`, signalling that thinking has begun.